**Q: For an email-agent listener, I assumed the sensible default is a keyword list like "urgent" or "asap", with AI saved for hard cases. Is that what the skill says?**

No, it says the reverse. The listener-creator skill in the email-agent demo (Anthropic's claude-agent-sdk-demos repository) guides Claude in writing listeners, which are TypeScript files that react to email events. It tells Claude to default to AI classification through `context.callAgent()` unless the filter is purely identity-based, such as all emails from one person.

The skill gives four reasons: AI avoids brittle keyword matching, adapts to nuanced language and context, makes better decisions about urgency and categorization, and reduces false positives. It marks this kind of check as something to avoid:

```typescript
// AVOID: Hard-coded keyword lists (brittle and prone to false positives)
// const isUrgent = subject.includes("urgent") || subject.includes("asap");
```